# Experiment plan: raising effort for a log-analysis service on bedrock-runtime

**Question.** Does moving from `medium` to `high` effort improve root-cause answers enough to ship? The service sends Messages API requests to Claude Sonnet 5.6 on Amazon Bedrock (bedrock-runtime) with adaptive thinking, where Claude decides per request whether reasoning is needed. Effort is the main control over how often and how deeply that happens.

**Eligible models.** On bedrock-runtime the feature covers Claude Sonnet 5.6, 5.5, 5 and 4.6, Claude Opus 5.6, 5.5, 5, 4.8, 4.7 and 4.6, Claude Fable 5.2, 5.1 and 5, Claude Mythos 5.2 and 5.1, and Claude Haiku 5.5. Any follow-up trial must draw from that set.

**Method.** Take a sample of real traffic and send the same requests under both settings. Nothing ships until the two runs have been compared.

**Measurements.** Compare thinking frequency, output tokens, latency and the quality of the answers. The token figures come from each response's usage, where `usage.output_tokens_details.thinking_tokens` shows how much Claude thought. A response reports it in this shape:

```json
{"usage": {"output_tokens": 505, "output_tokens_details": {"thinking_tokens": 163}}}
```

Tracking that field over the full sample reveals what the effort change did. The logging code must also accept responses without a thinking block, since no effort level guarantees one.

**Known risk.** From `high` upward, Claude is likelier to use every token that `max_tokens` permits. Set the limit with headroom before the `high` run begins.